**Q: I'm new to this and a bit puzzled. Anthropic already sells Claude itself, so why did it create a reseller program at all?**

Anthropic's explanation starts from the point that businesses have long relied on trusted local partners to adopt new technologies. It said that as more businesses move AI into production, they need partners with deep technical expertise and strong support behind them. A dedicated reseller program in the Claude Partner Network, Anthropic said, would help businesses work with partners in their local languages and currencies, and through existing contracts with the authorized partners they already work with. The program launched in Japan and Korea with nine initial partners.